**In-process tool execution**

No subprocess runs the custom tools at Stage 1 of Anthropic's agent-sdk-workshop guided demo. When the agent asks for company news or financials, the Python function behind that tool executes locally, inside the very process that runs the application. Although the tools are registered as a server through `mcp_servers`, their code stays in-process. That is how the Python Claude Agent SDK treats tools defined with the `@tool` decorator and bundled with `create_sdk_mcp_server()`.